`{reason}` carries the fix in the following 400 `invalid_request_error` from server-side fallback, the Claude API beta that retries refused requests on another model:

```text
the effective fallback request for '{entry}' is invalid with `fallbacks[].{field}` overridden: {reason}
```

The message means that the request, once the entry's settings are applied, isn't valid for that fallback model. Change the entry's field in the way `{reason}` describes.